A consultant helping a client automate several jobs wants to know which ones would benefit from having one AI agent draft and another review in a loop. Anthropic's article "Common workflow patterns for AI agents—and when to use them" (March 5, 2026) names this the evaluator-optimizer workflow, in which a generator refines its output based on an evaluator's feedback, and suggests considering it in three kinds of cases. The first is code generation with specific requirements, such as security standards, performance benchmarks or style guidelines. The second is professional communications where tone and precision matter. The third is any scenario where first-draft quality consistently falls short of requirements. Going down the client's list, the consultant can flag the code that must meet security standards, the carefully worded letters, and any task whose first drafts keep missing the mark.